**Best single habit for Claude Cowork?**

Austin Lau, growth marketing lead at Anthropic, named one in June 2026: make Claude ask you questions before it starts. He called it the single most useful habit he has built with Claude Cowork, the part of the Claude desktop app where you describe an outcome and Claude does the work. His suggestion is to include this line in your prompt: "Before we begin, repeat my ask back to me so we're aligned, then ask me as many clarifying questions as you have." The line asks for two things before any work begins, a restatement of your request and Claude's clarifying questions about it.